Adspirer Marketing Analytics, Adspirer's plugin in the Claude marketplace, reports spend, clicks, conversions, CPA (cost per acquisition) and ROAS (return on ad spend). Its reporting spans Google, Meta, TikTok, LinkedIn, Amazon, Microsoft, ChatGPT and Walmart Ads, with a blended cross-channel view. Beyond the ad platforms, the plugin also covers Google Analytics 4, Search Console and Tag Manager.